A member may ask Claude, through an artifact's "Send to" option, to create a copy in a partner application. The Claude Compliance API logs the request itself, so an entry does not prove that a copy exists. Coverage can also have gaps: reporting comes from the member's Claude app, and some requests may go unrecorded. The entries returned by `GET /v1/compliance/activities` carry the type `claude_artifact_partner_send_requested`.